**Claude Code asks for a login or shows the wrong provider**

A login request, a different provider in `/status`, or a missing `API provider` line means Claude Code's setup for Claude Models on Google Cloud (Anthropic managed) needs three checks. The version must be at least 2.1.307:

```bash
claude --version
claude update   # if the version is older
```

`CLAUDE_CODE_USE_ANTHROPIC_GOOGLE_CLOUD` has to equal `1`. Neither the shell nor any settings file may set `CLAUDE_CODE_USE_BEDROCK`, `CLAUDE_CODE_USE_FOUNDRY` or `CLAUDE_CODE_USE_ANTHROPIC_AWS`. You can leave the Google managed switch, `CLAUDE_CODE_USE_VERTEX`, in place. Any variable change needs a restart of Claude Code.